A developer who knows which Zoom integration to build, but not which plugin skills it requires, can look up the scenario and read off the skill combination along with a link to a use-case or reference file on it. That mapping is the "Common Use Cases" table of the `zoom-general` skill. The skill ships in the Zoom plugin under `partner-built/zoom-plugin` in the GitHub repository anthropics/knowledge-work-plugins.